**Self-check quiz: structured outputs on Claude 5.5 and earlier**

Structured outputs constrains Claude API output to a JSON schema. "Earlier models" below means Claude Mythos Preview and versions 5.5 or lower.

**1. An enum holds `"Conversation Topic 1"`, `"Conversation Topic 2"` and `"Conversation topic 3"`. Claude Opus 5.5 returns `"Conversation Topic 3"`. Did the request fail?**
No. The capital T makes it a value outside the enum, but completion is normal, with no special `stop_reason`. Compare without regard to case, and never define values that differ only by it.

**2. Do earlier models have their own JSON Schema rules?**
They follow the general limitations, with three differences: most nonstandard keywords are accepted; `enum` and `const` capitalization can vary in the output; and `"$ref": "#"` outside `$defs` and `definitions` is accepted even though Claude can't nest a value there.

**3. An optional `discount` field keeps vanishing from output. Name two remedies.**
Require every property and allow `null` where the input might have no value, remembering that each nullable property counts toward the limit of 16 union-type parameters. Alternatively, keep optional properties and list them after the required ones.

**4. Which 4.x models are listed as supported?**
`claude-opus-4-8`, `claude-opus-4-7`, `claude-opus-4-6`, `claude-opus-4-5-20251101`, `claude-sonnet-4-6` and `claude-haiku-4-5-20251001`.

**5. And the rest of the supported list?**
`claude-opus-5`, `claude-opus-5-5`, `claude-opus-5-6`; `claude-sonnet-5`, `claude-sonnet-5-5`, `claude-sonnet-5-6`; `claude-haiku-5-5`; `claude-fable-5`, `claude-fable-5-1`, `claude-fable-5-2`; `claude-mythos-5`, `claude-mythos-5-1`, `claude-mythos-5-2`; and `claude-mythos-preview`. The two 5.6 models support the feature but are not earlier models.